An operating partner who oversees several portfolio companies is tired of receiving a differently arranged spreadsheet for each one and wants every file to open the same way. Anthropic's datapack-builder skill, in the investment-banking plugin of the financial-services GitHub repository, has Claude create a workbook with a standardized tab structure: Executive Summary, Historical Financials, Balance Sheet, Cash Flow, Operating Metrics, Property Performance (if applicable), Market Analysis and Investment Highlights. Property Performance is the conditional tab, so a business with no such breakdown goes without it. The skill also fixes how the file gets made. In an instruction marked critical, it tells Claude to use the separate xlsx skill for all Excel file manipulation and to read the xlsx skill's documentation before proceeding with the build.